Claude Fable 5.1 has beta support for compaction and preserved thinking, where the API summarizes earlier messages and thinking blocks in the turns kept afterward can stay valid. The model is covered through the Messages API on the Claude API, Claude Models on Google Cloud (Google managed), Microsoft Foundry (hosted on Anthropic), Amazon Bedrock, and Claude Platform on AWS. One gap exists: Microsoft Foundry (hosted on Azure) does not list Claude Fable 5.1 for this feature.